**Giving one streamed Claude request its own timeout in PHP**

A single `createStream()` call in the Claude API PHP SDK can have its own timeout, but two mistakes defeat it. Passing the Guzzle client as `'transporter'` in that call's `requestOptions:` does nothing, as the key is ignored there. Leaving out `'stream' => true` holds back all output until the response is complete and makes the timeout apply to the entire stream. The correct form includes the flag and uses the key `'streamingTransporter'`.

```php
$http = new GuzzleHttp\Client(['timeout' => 5.0, 'stream' => true]);
$options = ['streamingTransporter' => $http];  // pass as requestOptions:
```